**Getting a Skill's description through the API**

*I've listed the Anthropic Skills in Python and have IDs and titles. How do I read what each one does?*

Retrieve the version details, which include `name` and `description`. In the Claude Cookbook Skills tutorial of October 14, 2025, this is done with `client.beta.skills.versions.retrieve()`, passing the skill's ID and its latest version. The call is part of the beta Skills API, so the Anthropic Python SDK client must send the `anthropic-beta: skills-2025-10-02` header:

```python
client = Anthropic(
    api_key=API_KEY, default_headers={"anthropic-beta": "skills-2025-10-02"}
)
for skill in client.beta.skills.list(source="anthropic").data:
    version_info = client.beta.skills.versions.retrieve(
        skill_id=skill.id, version=skill.latest_version
    )
    print(version_info.name, version_info.description)
```

The tutorial wraps the retrieve call in `try`/`except` so that one failed lookup doesn't stop the loop.